**`text`, `image`, `browser_state`: the browser `tool_result` contents**

`tool_result` blocks answering calls from Claude's browser use tool (`browser_toolset_20260801`) may contain only `text`, `image` and `browser_state` content blocks. An `image` can be added to any result other than a tab-management result. It is typically a screenshot taken after the action, which gives Claude the outcome without a separate `screenshot` call. The tab-management members excluded from this option are `new_tab`, `list_tabs`, `switch_tab` and `close_tab`.